Zero data retention, abbreviated ZDR, covers turning off thinking on Claude Platform: the feature is eligible. Turning off thinking is the Messages API option, set through `thinking.type`, that makes Claude answer a request with no reasoning first on the models that allow it. The eligibility has one qualification, which is that restrictions apply to Covered Models.